**Allowed API paths** is a list on an authorization server connection in Claude Tag federated agent access. It is needed only when one of the connection's allowed hosts covers the token endpoint's host. The list holds 1 to 32 paths. Every path starts with `/`, doesn't end with `/`, runs to at most 256 characters, and must not overlap the token endpoint's folder, such as `/oauth2` in `https://auth.example.com/oauth2/token`.